`server-capabilities.md` is a reference file of the `build-mcp-server` skill, which belongs to the `mcp-server-dev` plugin in the GitHub repository anthropics/claude-plugins-official. Its title is "Server capabilities — the rest of the spec", and it deals with MCP server features beyond the three core primitives. Seven features get their own entry: `instructions`, sampling, roots, logging, progress, cancellation and completion. The file says of them that "most are optional, a few are near-free wins."